**Can the TypeScript Agent SDK keep my inline settings off Claude Code's command line?**

Yes. Version 0.3.345 of the Claude Agent SDK for TypeScript added this value:

```ts
settingsDelivery: 'initialize'
```

With it, inline `settings` and `sandbox` are sent to Claude Code once it has started, and not on its command line. It needs Claude Code 2.1.327 or newer.

The same release deprecated leaving `settingsDelivery` unset, because a future release defaults to `'initialize'`. If your app runs a Claude Code older than 2.1.327, you must either update Claude Code or set `settingsDelivery` to `'argv'`. Choosing a value explicitly now means the change of default won't alter how your app delivers its settings.